The Model Builder managed-agent template in anthropics/financial-services is deployed in two steps from its own directory, `managed-agent-cookbooks/model-builder`. First, three environment variables are exported: `ANTHROPIC_API_KEY`, `CAPIQ_MCP_URL` and `DALOOPA_MCP_URL`. The deploy script is then run with the slug `model-builder` as its argument.

```bash
export ANTHROPIC_API_KEY=sk-ant-...
export CAPIQ_MCP_URL=... DALOOPA_MCP_URL=...
../../scripts/deploy-managed-agent.sh model-builder
```